Countersignatory orders are, while volume is low, answered by hand by a named group. According to the plugin's listing in the Claude marketplace, that group is currently the founder, who is disclosed as such. Because of this arrangement, deadlines on this exchange for human judgments are at least one hour.